**Where's the switch for citations on search results? I went looking for a request-level flag.**

The switch sits on the blocks themselves. Each `search_result` content block, which is how you hand Claude a piece of your own retrieved text, can carry an optional `citations` object with one boolean field, `enabled`. Leave it out and citations stay off, because disabled is the default. Opt in block by block:

```json
{
  "type": "search_result",
  "source": "kb://article-1234",
  "title": "Timeout Settings",
  "content": [{"type": "text", "text": "The default timeout is 30 seconds."}],
  "citations": {"enabled": true}
}
```

One constraint applies across the whole Claude API request: all of its search results have to use the same setting, so you can't enable citations on some and disable them on others.